**`workspace_member_limit_exceeded` (HTTP 400)**

`workspace_member_limit_exceeded` is an error code that the Claude API's Update Workspace Member endpoint can return. That endpoint, which is in beta, changes the role of a User in a Workspace. The code arrives with HTTP status 400 and appears in the response body as the value of `error.details.error_code`. General HTTP errors, which any method can return, are also possible on this endpoint.